**Q: Surely the newer the model, the more compatible its reasoning is? I expect Claude Opus 5.6 thinking to carry into Claude Fable 5.2 for certain, and I'm less sure about Claude Fable 5.1.**

A: You have those two reversed. A conversation that moves from Claude Fable 5.1 to Claude Fable 5.2 keeps its reasoning, which is stored in the thinking blocks of earlier turns. That matches the general pattern on the Claude API: switching into Claude Fable 5.2 or Claude Mythos 5.2 from most models preserves the reasoning, and so does switching between those two. Claude Opus 5.6 and Claude Sonnet 5.6 are the exceptions. When a conversation goes from either of them to Claude Fable 5.2 or Claude Mythos 5.2, their reasoning is dropped at the switch.